When an event needs Q&A or a practice session, the Zoom format that offers them is the webinar, since meetings have neither feature. The webinar audience is more restricted: attendees watch without video of their own and must raise a hand to unmute. Sign-up habits differ as well, with registration optional for a meeting but common for a webinar. This comparison appears in the Meeting SDK webinars reference of the Zoom plugin for Claude, published in the knowledge-work-plugins repository.